# Workshop Handout: Using `ant` on the Laptop You Brought

Today's session uses `ant`, Anthropic's CLI for the Claude API, on attendees' own macOS, Linux and Windows machines. Nobody has to manage a static API key.

**Station 1: sign in.** Run `ant auth login`. A browser opens, the CLI exchanges for a short-lived token, and it stores an OAuth profile, which is a saved login. Anyone working on a remote host without a browser runs `ant auth login --no-browser`, visits the authorize URL that it prints, and enters the code back in the terminal. Keep this kind of login for development on your own machine. CI, servers and containers authenticate with Workload Identity Federation.

**Station 2: find your files.** The profile lives under `ANTHROPIC_CONFIG_DIR`. Left unset, the location is:

| System | Folder |
|---|---|
| Windows | `%APPDATA%\Anthropic` |
| Linux, macOS | `~/.config/anthropic/` |
| Linux, macOS with `XDG_CONFIG_HOME` set | `$XDG_CONFIG_HOME/anthropic` |

Settings are in `configs/<profile>.json` and tokens are in `credentials/<profile>.json`.

**Station 3: make calls.** Try `ant models list`, which picks up the profile automatically. SDK code does the same, so a bare `Anthropic()` client works after login. A script that reads `ANTHROPIC_API_KEY` directly won't, because the login supplies nothing to that variable. Exporting `ANTHROPIC_API_KEY` is a separate method, API-key authentication.

**Station 4: sign out.** From `ant` 2.9.0, logout also revokes tokens, and a proxy or gateway named in `ANTHROPIC_BASE_URL` can receive them. On macOS and Linux, run `env -u ANTHROPIC_BASE_URL ant auth logout`. PowerShell has no `env` command, so its users run this in a new window, because it clears the variable there:

```powershell
$env:ANTHROPIC_BASE_URL = $null; ant auth logout
```